**Mock interview: explaining the scope of Claude for Foundation Models**

*Interviewer: Describe the package in two sentences.*

Candidate: It is a Swift package, in beta, that exposes Claude as a server-side language model inside Apple's Foundation Models framework. It conforms Claude to the `LanguageModel` protocol, so `LanguageModelSession` features such as `respond(to:)`, streaming, guided generation and tool calling behave as they do with Apple's on-device model.

*Interviewer: Could I treat it as my all-round client for the Messages API?*

Candidate: No. It is not a general-purpose Messages API client. What it makes public is the provider conformance plus the types that configure it and report on it, for instance `ClaudeLanguageModel`, `ClaudeModel`, `AuthMode`, `ClaudeServerTool` and `ClaudeServerToolActivity`. Someone who wants direct Messages API access in another language should use the Client SDKs.

*Interviewer: Which of those types do I start from, and what can I configure on it?*

Candidate: `ClaudeLanguageModel` is the entry point. The usual call supplies `name` and `auth`:

```swift
ClaudeLanguageModel(name: .opus5_5, auth: auth)
```

Its initializer also takes `baseURL`, `timeout` and `serverTools`. When `baseURL` is omitted, the value is `https://api.anthropic.com`.

*Interviewer: The framework belongs to Apple. Does my prompt pass through Apple on its way to that address?*

Candidate: It doesn't. The app sends its requests directly to the Claude API. Apple has no position in the request path and does not see prompts or responses.

*Interviewer: Where would I read the code?*

Candidate: The repository is `github.com/anthropics/ClaudeForFoundationModels`.